**`web_fetch_tool_result` content block**

`web_fetch_tool_result` is the content block through which a beta Claude Messages API response (`POST /v1/messages`) returns the outcome of the web fetch tool. Its fields are `tool_use_id`, an optional `caller`, and `content`. The value of `content` is a single block of one of two types: `web_fetch_result`, which holds what was retrieved, or `web_fetch_tool_result_error`, which holds an `error_code`.